A university student uses Claude without paying for it. A classmate with a subscription showed him a seminar presentation started from a ready-made slide layout, and he wants to know if his account offers the same thing.

The answer has two parts, according to Anthropic's announcement of September 16, 2026. Claude Artifacts are on every plan, including Free, so he has those. The Design, Slides, and Docs templates are different: they are in beta on paid plans only. What his classmate used was Claude Slides, which starts a presentation from a slide template instead of a blank page, and the Free plan does not include that template. To use it he would need a paid plan. On Pro, Max, Ultra, and Team the three templates are on by default.